For a TypeScript command-line tool, Bashir wants a `revert` step that runs after his agent finishes editing. File checkpointing in the TypeScript Claude Agent SDK (`@anthropic-ai/claude-agent-sdk`) restores changes made through Write, Edit, or NotebookEdit. His `opts` object contains `enableFileCheckpointing: true` and `extraArgs: { "replay-user-messages": null }`. Inside the loop over the first `query()` response, he keeps the first user message's UUID as the restore point, plus the session ID:

```typescript
if (message.type === "user" && message.uuid && !checkpointId) {
  checkpointId = message.uuid;
}
if ("session_id" in message && !sessionId) {
  sessionId = message.session_id;
}
```

The revert step resumes the session with an empty prompt, which opens the connection. Spreading `opts` keeps checkpointing enabled, and the rewind call goes inside the loop:

```typescript
const rewindQuery = query({
  prompt: "",
  options: { ...opts, resume: sessionId }
});
for await (const msg of rewindQuery) {
  await rewindQuery.rewindFiles(checkpointId);
  break;
}
```